Fewer resources, cloud credentials in place of Claude API credentials, and a refusal of both `organization_id` and `profile`: these three changes apply when the beta Anthropic Terraform provider points at Claude Platform on AWS or at Claude Models on Google Cloud (Anthropic managed). Both blocks include `workspace_id`. The AWS one adds `platform = "aws"`, `aws_region` and `aws_account_id`. The Google Cloud one looks like this:

```hcl
provider "anthropic" {
  platform             = "google_cloud"
  google_cloud_project = var.google_cloud_project
  workspace_id         = var.workspace_id
}
```